**API keys, audit trails and webhooks in Automox via Claude**

API keys in Automox are the subject of three tools available to Claude: `create_global_api_key`, `delete_global_api_key` and `create_user_api_key`. Auditing has `audit_events_ocsf` and `audit_trail_user_activity`. Data extracts and webhooks appear as `create_data_extract` and `create_webhook`, while action sets appear in `delete_action_set` and `delete_action_sets_bulk`. Each of these tools is part of the official Automox MCP server, the Model Context Protocol server listed in the Claude marketplace.